**I built a custom waiting room with Zoom's Video SDK for Web, and moving people into the main session is flaky. Does the Zoom plugin's preflight runbook explain those pitfalls itself?**

It does not explain them itself; it sends readers to another file. Under "Field Pitfalls (Custom Flows)", the Video SDK Web runbook in the Zoom plugin for Claude, part of Anthropic's knowledge-work-plugins repository, says to review `troubleshooting/common-issues.md`. The relevant part of that file is headed "Real-World Integration Pitfalls (Custom Waiting Room Flows)". The runbook gives that pointer for two kinds of trouble: transfers from a waiting room to the main session, and browser or CSP (Content Security Policy) edge cases.